An enterprise with detailed credential policies and a two-person startup that runs GitHub Actions can, according to Anthropic, both use one approach: signing in to the Claude Platform just as they do to the other parts of their stack. Anthropic made this point on June 17, 2026 about Workload Identity Federation (WIF), its feature for issuing scoped, short-lived credentials in place of static API keys.